**Q: I want my agent's files on a separate data volume, say `/data/agent`. Which option controls that for the `ant` worker, and is there a catch?**

Use `--workdir`. For the `ant` CLI worker in self-hosted Claude Managed Agents (beta), this flag names the directory where the worker downloads skills and where tools read and write files. Without it, the worker uses `.`, the current directory.

The catch is that the directory must exist before the worker starts, so create it in your startup script:

```bash
mkdir -p /data/agent
ant beta:worker poll --workdir /data/agent
```

Skills then land in `/data/agent/skills/<name>/`. Since this working directory differs from `/workspace`, where Anthropic's cloud sandboxes keep skills, update your agent's system prompt so Claude can locate the skill files.